During a code review, Lena flags every line in her teammate's C# project that prints a log message to the console. She remembers that this habit once broke a local Model Context Protocol (MCP) server she built for Claude for Desktop, and she wants all of the lines removed.

Whether she is right depends on the transport, the channel an MCP server uses to exchange messages with its client. Her old server was STDIO-based, and there `Console.WriteLine()` and `Console.Write()` must never be used, because writing to standard output (stdout) corrupts the JSON-RPC messages.

Her teammate's server is HTTP-based. For an HTTP-based MCP server written in C#, standard output logging is fine, since it doesn't interfere with HTTP responses. The log lines can stay as long as the server runs over HTTP.